A plant manager already spent a setup session explaining timezones and shift patterns, and he does not want to repeat it whenever a defect investigation starts. Anthropic's Claude for Manufacturing plugin is written to avoid that repetition. Its `root-cause-capa` skill tells Claude to read timing facts from the `## Plant context` block, which holds what the `onboarding` skill already established, rather than asking again.

Three things are read from that block. The first is each data source's timezone, along with whether its timestamps are zone-aware or naive. The second is the production-day boundary and the cross-midnight attribution rule, which decides the production day that a shift crossing midnight belongs to. The third is the observed clock skew from the offset self-check, in which `onboarding` cross-correlates one event recorded in two systems and reports the measured difference.